The general counsel of a medical-device maker is opening teams in two EU countries and would like one offer letter for both, with the same freedom to dismiss that the company's US letters state. The hiring-review skill of Anthropic's employment-legal plugin, in the anthropics/claude-for-legal repository, points against both wishes.

According to the skill, the EU has no at-will employment, meaning termination by either party without cause or notice. Termination there requires cause and notice, and often works council consultation or collective redundancy procedures. As for a single letter, the skill says offer letter requirements vary by member state, although notice periods and written particulars are standard. It therefore has Claude check each letter against the country where that employee works: whether the notice period meets the statutory minimum and whether the required particulars are included.